**Adding design guidance to a frontend system prompt**

To give Claude design guidance on top of its frontend-engineer instructions, concatenate the two strings with `"\n\n"` between them and send the result as the system prompt. The Claude Cookbook frontend aesthetics guide (October 21, 2025) does this in Python, combining its base prompt (tech stack and output format) with its full aesthetics prompt. In the recorded run, a SaaS landing page took 98.2 seconds, landed as a timestamped file in `html_outputs/`, and appeared in the browser. The notebook helper that performs those steps, calling `claude-sonnet-5-5`, is `generate_html_with_claude`:

```python
generate_html_with_claude(
    BASE_SYSTEM_PROMPT + "\n\n" + DISTILLED_AESTHETICS_PROMPT,
    "Create a SaaS landing page for a project management tool",
)
```